**From interview to decision record: the order of events in `/scaffold-commerce-agent`**

The `/scaffold-commerce-agent` command belongs to commerce-builder, a Claude Code plugin in the GitHub repository `anthropics/commerce-agents`. It scaffolds a shopping agent (for customers), a merchant agent (for operators), or both. No code is written until three stages have passed.

*First, the interview.* Claude asks about the stack but is told to skip three topics: scale, cost and model tier. The config defaults stand until evals give a reason to change them.

*Second, the plan back (Step 2b).* Claude restates the plan in a single message and waits for a yes. The message covers the role or roles, the layout, the shell and client, how identity is bound on each surface, whether each backend method is live, sandbox, fixture, stub or absent, sessions, posture, renderer modes, the v1 flow index, the gates, the assumptions taken for skipped questions, and the reference tag or commit. The gates line names fencing, provenance, caps and the prompt-stability test. A merchant agent's line also names guardrails, host approval and the approval surface.

*Third, the record.* After the yes, Claude writes the plan into the project's `CLAUDE.md` under this heading:

```
## Commerce agent decision record
```

When both roles are built, each agent gets its own subsection. The record includes `domain_search_notes` and `domain_rules`, and it names the auth mechanism and where the principal comes from, but it never contains a credential. Two other commands, `/add-commerce-flow` and `/author-commerce-evals`, read this part of `CLAUDE.md`, so it is updated whenever a decision changes. Scaffolding itself, Step 3, comes after this.